Response relevance and query comprehension accuracy are both measured by reviewing conversations from a Claude support chatbot. For response relevance, rate how well each reply addresses the customer's specific question or issue, use LLM-based grading for scale, and target a score of 90 percent or above. For query comprehension accuracy, take a sample of conversations and assess whether Claude correctly interpreted the customer's intent, the critical next steps and what successful resolution looks like. The aim there is 95 percent or higher.